**`files-api-2025-04-14`: optional, but not neutral**

`files-api-2025-04-14` was the beta header for the Files API. It stopped being required on the Claude API on August 19, 2026, when the Files API came out of beta. That applied to calls to the `/v1/files` endpoints and to Messages API requests that reference an uploaded file. Sending the header still had an effect, however: `/v1/files` requests that included it kept working and received the previous response format instead of the current one.